Imagine pointing a second AWS account at Claude Platform on AWS and seeing every call rejected with the text "Outbound web identity federation is disabled for your account", even though the first account works. The fix is applied per AWS account, which means that running it for the first account did not cover the second. A single run for the new account is enough:

```bash
aws iam enable-outbound-web-identity-federation
```